Priya administers Claude for an engineering firm on the Enterprise plan. A team has built an in-house MCP server that hands Claude packaged instructions, and she wants to know whether anyone examines those files before Claude uses them.

These packaged instructions are skills served through the MCP Skills extension, and Anthropic scans them in two cases. Skills from directory connectors are scanned. Skills from custom connectors are scanned in Enterprise organizations that have security scanning turned on.

The team's server is a custom connector, so the answer depends on her organization's setting: with security scanning on, Anthropic scans its skills. She tells the team that scanned skills have extra limits on fetch time, file types, and paths, and that a scan can block a skill version. On Team and Enterprise plans, the organization must also turn skills on before Claude can load them for members.